**Separating inputs from calculations in openpyxl**

To keep inputs and calculations on different sheets, a script can start from `Workbook()`, rename the active sheet with `ws.title`, and add a second sheet with `wb.create_sheet`. Formulas are assigned as strings, and a hardcoded input gets a blue font.

```python
wb = Workbook()
ws = wb.active; ws.title = "Inputs"
ws["C2"].font = Font(color="0000FF")
calc = wb.create_sheet("DCF")
calc["C5"] = "=Inputs!C2*(1+Inputs!C3)"
wb.save("./out/model.xlsx")
```

These lines are excerpted from the `openpyxl` example in xlsx-author, the headless workbook skill of the earnings-reviewer plugin in Anthropic's financial-services repository.